**Missing `ruby`, `python3` or `node`**

Starting a Model Context Protocol (MCP) server script requires the command that runs it: `ruby` for a Ruby server, `python3` for a Python server, `node` for a Node.js server. Confirming that this command is available is the troubleshooting step to take when `client.rb`, the Ruby client in the "Build an MCP client" tutorial, reports the error `Failed to spawn server process`.